Puppies grow up and owners stop opening the app, yet a dog-training coach's saved notes on sit, stay and recall drills remain. The developer hunts for a platform setting that expires old notes after a while.

With Claude's memory tool, that decision sits in her own code. The tool's zero data retention (ZDR) details read "Client-side memory storage where you control data retention." Client-side means that Claude only requests operations on files under `/memories`, while the application runs them against storage that the developer chooses. How long a memory file lives is set by the developer, not by the platform.

In practice she schedules a periodic cleanup that deletes memory files nobody has accessed in a long time, and she caps how large a file can grow. Controlling the storage does not lift the tool's ZDR exception: it is eligible, with restrictions for Covered Models.